**Q: I was chatting with Claude Code about something off-topic and now it's probably sitting in my Cognee memory. Once the Cognee Memory plugin has stored something, I'm stuck with it, right?**

You aren't. The Cognee Memory plugin includes a component called cognee-forget, which removes data stored in Cognee memory. It is meant for the moment when a user asks to forget, delete or remove something from memory. The plugin's marketplace listing gives two sample requests: "forget what we talked about tennis" and "delete that from memory". For your off-topic conversation, a request phrased along those lines and naming the subject is the kind of thing cognee-forget is designed to handle.